**Exit status `1`: contradictions `axt-verify` looks for**

Exit status `1` marks a verification failure in `axt-verify`, Anthropic's checker for the Access Transparency transparency log (beta). These inconsistencies trigger it:

- An event in the run's window differs from an earlier run's record: other leaf bytes, another index, or no index where it had one.
- One activity `id` sits at two indices, or twice at one index with different content, within one run or one `events FILE` input.
- A proof comes back for a `leaf_index` you did not request.
- An event is still pending 24 hours after first being seen.